**Learning what to do after launching Claude Tag**

Once Claude is turned on in a Slack workspace, admins still have decisions ahead: how to handle access, how to manage spend, and how to roll out in phases. Claude Academy has a tutorial that covers this post-launch stage for Claude Tag, which is available on Team and Enterprise plans. It is titled the Claude Tag admin guide, and its address is `academy.claude.com/tutorials/claude-tag-admin-guide`.